**Briefing for a finance team: payments, rules and access in the Atlar connector for Claude**

*What is Atlar?* By the account of its Claude marketplace listing, Atlar is an AI-native treasury platform built for finance teams. Cash management, payments, forecasting, bank reconciliation and investments are brought together on it, across 100+ countries of bank and ERP (enterprise resource planning) connections. These are the listing's claims about the product.

*Which tools relate to payments?* The connector, which is the link between Claude and Atlar, includes four tools whose names point to transfers, scheduling and approval. Credit transfers have two of them, `query_credit_transfer_batches` and `query_credit_transfer_templates`. Payment schedules have `query_payment_schedules`, and approval chains have `query_approval_chains`.

*Which tools relate to rules?* Two tool names end in "rules". They are `query_categorization_rules` and `query_sweeping_rules`. Together with the four above, they make six tools that all start with `query_`, which matches the connector's stated purpose of querying Atlar data.

*How is access controlled?* The listing says that Claude queries Atlar "with the same role-based permissions and audit trail as inside Atlar itself." Role-based permissions are access rights assigned according to a person's role, and an audit trail is the record kept of activity. For a team that already uses Atlar, the claim means that a query made through Claude falls under the permissions and the audit trail that apply when working in the platform directly.